Marco, a designer at a small studio, is used to a strict relay: a product manager writes the brief, he draws the screens, and an engineer builds them. He has started asking whether those lanes still have to stay so separate.

According to Anthropic's case study on Figma, Figma Make is blurring the boundaries between different roles. Figma Make is the Claude-powered product that creates interactive prototypes or apps from descriptions or existing Figma designs. The case study calls the shift deeper than tools and says it changes how teams approach product development: engineers can design, product managers can prototype, and designers can ship software.

For Marco, the practical step is to copy his mockup from Figma Design into Figma Make, where Claude adds logic, animations and responsive behaviors. His engineer or product manager could start from scratch with a typed prompt.